**Why a vanished row sends an owner hunting for a problem**

An owner who saw Portland in last week's sales breakdown and finds only Salem and Eugene this week will suspect broken data, even if Portland simply sold nothing. Listing Portland at USD 0 with a note such as "no sales recorded this period" tells the owner something true, whereas leaving it out adds only noise. Claude is instructed to print the zero row in such cases by the report-builder skill, one of the skills in Anthropic's Small Business plugin.